A request such as "summarize each of these hundreds of documents" reaches a Claude Managed Agents (beta) agent with dynamic workflows as plain text inside one event. The text sits in a `text` content block, the block sits in `content`, and the event's type is `user.message`. With the event stream already open, the client posts a one-item `events` list through `client.beta.sessions.events.send`. Shown in TypeScript:

```typescript
const task = "Summarize each of these documents.";
const stream = await client.beta.sessions.events.stream(session.id);
await client.beta.sessions.events.send(session.id, {
  events: [{ type: "user.message", content: [{ type: "text", text: task }] }],
});
```